A client service associate typed a family's name exactly as it appears in CAIS, yet the reply came back without a single number, only several similar names and a question about which one was meant. She assumes she misspelled something.

She may not have. According to `providers/cais/ask-caisey.md` in Anthropic's Claude for Financial Advisors plugin, CAISey, CAIS's assistant, may answer a question about a household with no figures at all. It lists the households whose names match and asks which one is meant. The file notes that CAISey has done this even when the question named the household exactly as CAIS records it. The plugin gives Claude a procedure for this case: look for the household it was handed among those listed, reply once with that name if exactly one matches, and otherwise return `IDENTITY MISMATCH` with every household CAISey listed.